Nadia, program lead at a job-training nonprofit, has a list of six prospective funders from Claude and is about to copy the deadlines into her team's calendar.

Results from the `/funder-and-grant-research` skill in Claude for Nonprofits, used in Claude Cowork, call for three checks before she does that. First, Nadia follows the source link for each funder and makes sure Claude's summary matches the funder's website, removing any funder that doesn't match. Second, she confirms each deadline on the funder's own website before planning around it, since deadlines and priorities change. Third, she reviews the details that Claude said it couldn't confirm, such as a grant amount. If one of those details isn't on the website, she asks the funder directly.